Output tokens cost five times as much as input tokens on `claude-fable-5-2`: $40 per million against $8 per million. A job with 3 million input tokens and 1 million output tokens comes to $64 at those base prices ($24 plus $40). Sent through the Batch API, whose requests are 50% off for both input and output, the same job costs $32. These are the base and batch prices of Claude Fable 5.2.